After a refactor, a film studio's admin panel began serializing every untouched form field as `null`. Editors who changed only the guidance text for Claude in a Slack channel found that the channel's own model choice had vanished.

The Claude Tag API (beta, Claude Enterprise organizations only) treats an absent key and a `null` differently within the `settings` object. A setting left out is unchanged. A setting sent as `null` is cleared, so the channel or workspace inherits it again. The faulty request did this:

```json
{"settings": {"instructions": "Refer to shots by scene number.", "model": null}}
```

The corrected serializer omits untouched fields:

```json
{"settings": {"instructions": "Refer to shots by scene number."}}
```

The panel should reserve `null` for a deliberate reset. Two cases have their own rules for clearing: the reply mode and a restricted pool.